Priya is building an admin screen that shows which built-in tools a newly created agent has settings for. Her first draft hard-coded three rows for shell, editing and reading, and a colleague asked where the web tools had gone.

The agent comes from Managed Agents in the Claude API. The Create Agent endpoint, `POST /v1/agents`, is in beta and needs the header `anthropic-beta: managed-agents-2026-04-01`. In the returned agent, a `tools` entry of type `agent_toolset_20260401` has a `configs` array of per-tool configuration objects. Besides `bash`, `edit` and `read`, that array can hold objects for `write`, `glob`, `grep`, `web_fetch` and `web_search`, so Priya's screen needs room for eight tools.

With the response saved as `agent.json`, this command lists the names present:

```bash
jq '.tools[] | select(.type == "agent_toolset_20260401") | .configs[].name' agent.json
```